**Two workspace IDs plus one API key ID in a Claude usage query: union or intersection?**

Both, at different levels. The Usage and Cost Analytics API (beta) joins the values inside one list filter with OR and joins separate filters with AND. Your query therefore matches usage that came from either workspace and was also authenticated by that key. Each filter holds up to 100 values, most dimensions you can group by have one, and grouping isn't required to use them. This Python SDK call ANDs two filters without grouping; a second ID in `workspace_ids` would be ORed with the first:

```python
import anthropic

client = anthropic.Anthropic()

rows = client.beta.organization.analytics.usage.list(
    starting_at="2026-09-01T00:00:00Z",
    ending_at="2026-09-08T00:00:00Z",
    workspace_ids=["wrkspc_01JwQvzr7rXLA5AGx3HKfFUJ"],
    api_key_ids=["apikey_01Rj2N8SVvo6BePZj99NhmiT"],
)
```